An agent that writes a program to run many agents, and then starts a run of that program, is using a feature that is not eligible for HIPAA. The status comes from the parent product. Claude Managed Agents, which is in beta, lacks HIPAA eligibility, and that applies to every Managed Agents sub-feature. The one described here is named dynamic workflows.